The Claude memory tool meets two data handling criteria at once: it is eligible for zero data retention (ZDR) and it is eligible for HIPAA. The tool gives Claude a directory of files that persist from one conversation to the next, stored by the developer's application. An application subject to both requirements can therefore use it. One caveat attaches to the ZDR side alone, where restrictions apply to Covered Models. Both statuses concern requests to `/v1/messages` with the `memory` tool.